**How to request JSON from Claude and parse it in Python**

These steps follow the Claude Cookbook "JSON mode" recipe of March 3, 2024, which uses the Anthropic Python SDK and the legacy model Claude Haiku 4.5.

1. Install the SDK with `pip install anthropic`.

2. Create a client, send one user message, and read the reply text from `.content[0].text`:

```python
import json
from anthropic import Anthropic

client = Anthropic()
MODEL_NAME = "claude-haiku-4-5"

message = (
    client.messages.create(
        model=MODEL_NAME,
        max_tokens=1024,
        messages=[
            {
                "role": "user",
                "content": "Give me a JSON dict with names of famous athletes & their sports.",
            },
        ],
    )
    .content[0]
    .text
)
```

3. Look at what came back. In the recipe's run on `claude-haiku-4-5`, the reply opened with "Here is a JSON dictionary with names of famous athletes and their respective sports:" and only then gave the object. Text like this is not JSON, so the whole string cannot go straight to the parser.

4. Keep only the span from the first opening brace to the last closing brace, and parse that:

```python
def extract_json(response):
    json_start = response.index("{")
    json_end = response.rfind("}")
    return json.loads(response[json_start : json_end + 1])

extract_json(message)
```

`index` searches from the front, `rfind` searches from the back, and the `+ 1` keeps the closing brace inside the slice. The recipe's result was a Python dict with an `athletes` list of name and sport pairs.

This helper suits a reply holding a single JSON object. For very long, complicated prompts with several JSON outputs, the brace search stops working, and each item should be requested in its own specified tags.